**Do I create a new login to use MGT Quoting in Claude?**

A new login isn't part of it. You sign in to the MGT Quoting plugin with the MGT credentials you already have. What you do need is an MGT agency account, and that account must have quoting access. An agent without such an account, or whose account lacks quoting access, doesn't meet the plugin's requirement. The plugin is meant for licensed insurance professionals quoting MGT small-business commercial insurance from within Claude.